**Q: I expected a confirmation prompt before my Claude Managed Agents agent launched a big workflow, but it just started. Did I miss a setting?**

You didn't miss a built-in approval step, because Claude Managed Agents (beta) has none before a workflow run begins. A workflow is a program that the agent writes to run many agents, and the agent starts the run during the very turn in which it writes that program.

To see the plan beforehand, put the request in your instructions to the agent. Tell it to describe the run and to wait for your approval, for example: "Before you start a workflow run, describe it to me and wait until I approve." Should a run start without your approval anyway, ask the agent to stop it.